**Q: One S3 bucket for both EFS on Bedrock and EFS on Claude Platform: OK?**

No. The Amazon S3 bucket that you connect as customer-owned storage for Enterprise Frontier Safeguards (EFS, in beta) on Claude Platform must not also be used for Enterprise Frontier Safeguards on Amazon Bedrock. Customer-owned storage is the feature that keeps a workspace's Sealed Safety Data in a bucket in your own cloud account.

If you already have a bucket for EFS on Amazon Bedrock, use a different one for Claude Platform, with its KMS key and IAM roles. The setup file from the Claude Console can create all three through CloudFormation or Terraform. When the file creates the bucket, don't reuse the name of a bucket that you already own.